A report that labels every ended Claude Managed Agents session as failed would miscount, since sessions that finish normally and sessions that hit an error are announced by the same webhook type. A developer waiting for a thread-level event for the primary thread of a multiagent session would also be looking in the wrong place, as that ending appears at the session level. Both situations arrive as `session.status_terminated`, which fires on completion or on error.